**Q: Our deploy script re-sends the same `authorization` header value to our Claude API telemetry destination on every run. Nothing really changes, so why does `updated_at` keep moving?**

That is expected behavior. For a telemetry destination in the Claude API (beta), any update that sets a header value changes `updated_at`, even when the value matches the one already registered. These headers are the request headers that the API sends with every delivery to your OpenTelemetry collector, typically its authentication header.

In your setup, a newer `updated_at` doesn't prove that the configuration differs from before. You can't compare the values through the API either, since header values are write-only and reads return only `header_names`.